Before writing any application code, Hana, a freelance developer working for a bakery chain, wants a quick terminal check that her API key works and that a certain revision of her client's skill can be fetched.

One curl command against the Claude API's Get Skill Version endpoint covers it. She sets three shell variables: `SKILL_ID` for the skill's unique identifier, `VERSION` for a version ID or the literal `latest`, and `ANTHROPIC_API_KEY` for her key.

```bash
curl https://api.anthropic.com/v1/skills/$SKILL_ID/versions/$VERSION \
    -H 'anthropic-version: 2026-10-21' \
    -H "Authorization: Bearer $ANTHROPIC_API_KEY"
```

The host is `api.anthropic.com`, the key travels as a bearer token in the `Authorization` header, and `anthropic-version` is set to `2026-10-21`. A 200 response carries a `SkillVersion` object. Requests with the `skills-2025-10-02` beta header address versions by Unix epoch timestamp instead.